A logistics company runs its dispatch software in C#, and its platform team has settled on Vertex AI as the place where all model calls go. Priya, the backend developer on the project, has been sketching her own HTTP wrapper so the dispatch service can ask Claude to summarize driver notes. She assumed no ready-made .NET client existed for that route.

The Anthropic C# SDK covers this case with a dedicated package, Anthropic.Vertex, for using Claude through Vertex AI. Its client class is `AnthropicVertexClient`. The Vertex provider first shipped in version 0.0.1 of Anthropic.Vertex, released on 2026-02-12, and later releases added features on top of it; version 1.1.0 came out on 2026-12-18. Priya can drop the wrapper and build the dispatch service on Anthropic.Vertex.